The mixed-format rule for MCP Registry aggregators, services that collect server listings from the registry, covers a pair in which one version of an MCP server is a valid semantic version and the other is not. The aggregator SHOULD treat the semantic version as later. A separate rule, that a version marked "latest" counts as later, is listed ahead of it, which matters because the registry always marks an unparseable version "latest" at publication. The MCP Registry is currently in preview, and breaking changes or data resets may occur before general availability.